`/mnt/memory/<store-name>/` is the directory where an agent in a self-hosted Claude Managed Agents sandbox looks for the contents of an attached memory store. Under the `ant` CLI worker (`ant beta:worker poll`), the agent finds nothing there, because that worker does not mount memory stores. The session is not blocked and runs anyway, and nothing is synced back to the store that Anthropic holds. Memory stores are mounted by the SDK worker, `EnvironmentWorker`.